Does the model need to read each tool result before choosing the next call? For a Claude API agent that pulls the same metric from many servers, the answer is no, and Claude can write a single script covering all the calls, with no further sampling until the script ends. This is programmatic tool calling. For a debugging chain, where every result decides the next move, the answer is yes and the gain is small. A fixed overhead also leaves little benefit when only a handful of small calls are involved.